Claude Fable 5.2 (`claude-fable-5-2`) calls should carry the server-side `fallbacks` parameter by default. This beta Claude API parameter names a model to take over after a policy decline, and it is opt-in: omit it and a refused request simply stops.

```python
client.beta.messages.create(
    model="claude-fable-5-2",
    max_tokens=16000,
    betas=["server-side-fallback-2026-07-01"],
    fallbacks=[{"model": "claude-opus-4-8"}],
    messages=[{"role": "user", "content": "..."}],
)
```

The Batches API rejects the parameter. On Amazon Bedrock, Vertex AI and Microsoft Foundry it is unavailable, and it is not listed for Claude Platform on AWS; register the client-side `BetaRefusalFallbackMiddleware` there.